**Building the URL to list an agent's versions on Amazon Bedrock**

A Managed Agents (beta) user on Amazon Bedrock who needs the full address for reading an agent's versions joins two pieces. The first is the regional host `bedrock.$AWS_REGION.amazonaws.com`, where `$AWS_REGION` stands for the AWS Region. The second is the path `/anthropic/v1/agents/$AGENT_ID/versions`, where `$AGENT_ID` stands for the agent's ID.

```
https://bedrock.$AWS_REGION.amazonaws.com/anthropic/v1/agents/$AGENT_ID/versions
```

The result is the address that the example request for the Claude API's List Agent Versions endpoint uses.